**Setup link waiting for a teammate** is the label on an unused Claude Tag setup link, a link an admin sends so that a colleague can submit a service's credential for Claude. When the service already has a connector page, the link appears with this label as a row in that page's **Access from** table, and the row reads **Setup link expired** once the link lapses. When no connector covers the service yet, the link is listed on the **Claude's connectors** tab under the heading **Setup links waiting for a teammate**.